A community radio station has a Claude agent build the week's playlist schedules as files. The volunteer who maintains the C# scheduler can already print the file names, but he is unsure which call fetches the contents.

With Claude Managed Agents, the C# SDK splits the job between two clients. Listing a session's files (a session is one run of the agent) goes through the beta client, `client.Beta.Files.List`, with `ScopeID` and the `Betas` value that `ScopeID` needs. Fetching a file goes through `client.Files.Download`, with no `Beta` in the path.

```csharp
var files = await client.Beta.Files.List(new() { ScopeID = session.ID, Betas = ["managed-agents-2026-04-01"] });
await foreach (var file in files.Paginate())
{
    if (file.Downloadable != true) continue;
    using var download = await client.Files.Download(file.ID);
    await using var target = File.Create(file.ID);
    await (await download.ReadAsStream()).CopyToAsync(target);
}
```

`ReadAsStream()` is awaited to get the content, and `CopyToAsync` writes that content to disk.